Rhizome AI, a plugin in the Claude Marketplace, places some FDA and Health Canada data in the additional set that Enterprise accounts can search. Its listing includes FAERS and MAUDE, the FDA adverse event databases, in that Enterprise set of 50+ more databases. Health Canada's clinical study reports (PRCI) are listed there as well.